A craft brewery's recipe-scaling assistant has run on the Claude API for a year. Each call carries the same long instructions about hops and yeast, and the contractor who inherited the code pays full input price for them every time. He would rather not study someone else's request-building code to fix that.

Prompt caching is the fix: a repeated request prefix is read from a cache at a small fraction of the input price. Claude Code can add it to an existing integration, because it ships with the Claude API skill. One prompt in Claude Code starts the work:

```text
/claude-api add prompt caching to this integration
```

When the skill ran on Anthropic's own measurement code, it placed cache breakpoints on the system block and on each of the two most recent user turns. Automatic caching, which places breakpoints itself, is the other low-effort route.